**Which internal destinations can the network block?**

Link-local addresses, including cloud metadata at `169.254.169.254`, and private ranges can be blocked with egress rules on the browser's container. Loopback is different: rules that are enforced outside the container cannot stop traffic to `localhost` or `127.0.0.1`. The distinction matters for Claude's browser toolset, in beta for Python and TypeScript, because a redirect or a followed link may lead to any of these targets even while a URL policy (`url_policy`, `urlPolicy`) vets each `navigate` URL.